Names that a Claude Enterprise MCP tunnel doesn't know never make it to the proxy. What makes a name known is a route, in every install, that matches the subdomain of the connector URL. Docker Compose installs additionally need the name listed under `servers` in `config/tunnel-client.yaml`. A mismatch has two remedies, fixing the URL or adding the route. After the subdomain, look at the end of the connector URL, where the MCP server's path, `/mcp` for example, has to be present.